**Q: Only our enterprise-tier customers can edit the system prompt and pick which tools Claude uses, and it's off by default. Does that fit the non-promptable guardrails?**

It doesn't. A non-promptable offering on Claude Platform needs limits that your product enforces, and the guardrail on instructions is that you write every instruction yourself. Three things stay out of end customers' hands:

- changing the system prompt
- choosing Claude's tools
- adding "custom instructions"

The rule holds even when the control is only an option, so a setting that ships switched off or appears on one tier still conflicts with it. To follow the guardrail, remove those settings for end customers, and have your own team author the system prompt and select the tools.